`user_profile_id` is the Python SDK parameter that fills in the `anthropic-user-profile-id` header. With Linked billing (beta), every Claude API request for a customer goes out as your operator service account and carries the customer's user profile ID this way. The request then counts in that profile's usage, no matter which party pays.

```python
message = client.messages.create(
    model="claude-opus-5-6",
    max_tokens=1024,
    messages=[{"role": "user", "content": "Hello, Claude"}],
    user_profile_id="uprof_01HV9Z",
)
```